A product manager writes long descriptions of each new feature, and the engineers still come back unsure what he meant. He wants something quicker to hand over. Chronograph, a portfolio monitoring and analytics company, once relied on lengthy specification documents that slowed its development cycles. Its Product team now uses Claude Artifacts, the feature Chronograph relies on for rapid prototyping, to build working prototypes and show them to engineering. Michael Bridge, Chronograph's Co-Founder and CTO, described the change in Anthropic's case study: "Product can now create working Claude Artifact prototypes that efficiently convey the key capabilities of new features to engineering, turning PRDs into prototypes at speed." PRDs are product requirements documents. The case study says Artifacts transformed collaboration between Chronograph's Product and Engineering teams.